Three seconds was the default time that Claude Code allowed for model discovery through an LLM gateway's `/v1/models` endpoint, as of version 2.1.269. For gateways that need longer than that to answer, the release of September 11, 2026 provided a way to extend the timeout. The environment variable added for this is `CLAUDE_CODE_GATEWAY_MODEL_DISCOVERY_TIMEOUT_MS`.